**Won't sending tool results late wreck my prompt cache?**

I assumed async tools on the Claude Messages API and prompt caching can't coexist, because a second result arrives for an old call.

**Answer:** They work together. A late result, meaning a further `tool_result` for a call first answered with `status: "running"`, is appended to the end of `messages`, so cached content usually stays unchanged. Watch three cases:

- Introducing the wait tool modifies `tools`, and that invalidates the cache. Declare it on the first request.
- Following an empty response, or one you omit from `messages`, a late result can invalidate the cache starting at the previous result.
- If the late result directly follows a response ending at a `compaction` block, invalidation can start at that call's latest result before the block.